Planning with a top-tier model while cheaper models do the bulk processing requires a separate model choice for each role. On the Claude Platform, that means defining one agent that dispatches subtasks and listing the subagents it can call, for example Claude Opus 5.5 in charge and Claude Sonnet 5.5 as the workers. The design is known as the orchestrator strategy, and the feature for building it is multiagent orchestration in Claude Managed Agents.